**If a plugin gets scanned again, which result does the API give me while the second scan is still running?**

You get the most recent completed one, if any exists. The Claude Enterprise Plugins API reports a single scan in `content_scan`, and when a version has several, the newest completed scan wins even if a later one is `processing` or `errored`.

On a plugin object, `content_scan` covers the served version, the one members receive. It has three fields: `status`, `assessment`, and `reason`. The `status` is `processing` during a scan, `completed` once it finishes, or `errored` when no result can be reported. A version that was never scanned has `null` for the whole `content_scan` field, so test for that before reading the inner fields.